A property-management app handles three sorts of paperwork: city notices posted on a public website, inspection reports saved on a manager's laptop, and a long building handbook consulted every day. The developer has been sending all of them to Claude in the same way and wants a better rule.

PDF support on the Claude API offers a source type for each case in its `document` content block. The city notices are hosted online, so they can be referenced by URL. The inspection reports live on a local system with no URL, so they go as base64-encoded data within the request. The handbook is large and used repeatedly, which calls for uploading it with the Files API and referencing its `file_id`, an approach that keeps request payloads small.

On other platforms, the developer should first confirm which source kinds are available.